The nightly test suite for a counseling practice's note-taking app has a shortcut built in. It calls each Claude API feature once from the practice's HIPAA-enabled organization, and anything that doesn't fail is marked "approved for patient data."

That logic is unsound. The API can reject ineligible features with a `400` `invalid_request_error` saying they are "not available for HIPAA-configured organizations", but a successful request isn't proof of coverage under the Business Associate Agreement (BAA). The error shouldn't be relied on to catch features that aren't covered.

The approved list has to come from documents instead. The signed BAA is the official source of truth for coverage. The team reads it, together with the HIPAA Implementation Guide and the feature eligibility table in Anthropic's data retention documentation, before sending protected health information (PHI) through any feature.